During a code review at an events startup, Daniel notices that a junior colleague has pasted the company's Zoom credentials into the iPhone app's source so that the app can get into video sessions by itself. He wants a clear rule to point to and an alternative to offer.

The rule appears in the iOS Video SDK skill of the Zoom plugin, a partner-built Claude plugin in Anthropic's knowledge-work-plugins repository: "Keep SDK key/secret on backend only." The app can do without them, because it joins with a token.

In the skill's implementation path, the backend generates a short-lived Video SDK token, and the iOS app joins the session with the user identity plus that token. Daniel asks his colleague to remove the Zoom Video SDK key and secret from the app and move them to a backend token-generation service, which the skill lists as a prerequisite.